**Decision guide: where does a Zoom Team Chat failure come from?**

The Team Chat troubleshooting guide in the partner-built Zoom plugin (anthropics/knowledge-work-plugins) links several symptoms to causes in different places. Match the symptom first, then look where it points.

**The browser shows `ERR_BLOCKED_BY_CLIENT`.** Look at the browser. An extension, ad blocker or privacy filter blocked the request. Try Incognito or disable extensions for your host, and confirm the backend route with `curl` before treating it as a server failure.

**You see "ngrok session expired".** Look at the development tunnel. Free ngrok URLs expire after 2 hours, according to the guide. Restarting ngrok and updating the Bot Endpoint URL solves it for now; a paid ngrok plan or a production deployment solves it for the long term.

**The app doesn't appear in Team Chat.** Look at the Marketplace settings, because the Team Chat surface is not enabled. Open Zoom Marketplace → Your App → Features → Surface, check **Team Chat**, configure the Home URL and Domain Allow List, and save.

**Requests to `/team-chat/api/channel/*` return `404`.** Look at your routes. The cause is a mismatch between the old and new demo structure. New pages belong at `/team-chat/user-demo` and `/team-chat/bot-demo`. If older UI still calls `/api/channel/list`, `/api/channel/messages` or `/api/channel/message`, keep those as compatibility routes in the backend.

**You get "Rate limit exceeded".** Look at request volume. The guide gives Zoom's limits as 10 requests per second per user and 100 requests per second per app.